**Q: Clinical Trial Initialization Skill in anthropics/healthcare: what does it actually do, start to finish?**

Four things. The Clinical Trial Initialization Skill, part of the clinical-trial-protocol skill in Anthropic's anthropics/healthcare repository, first collects the essential information about the intervention (a device or a drug) from the user. Second, it creates a unique intervention identifier that is used for file management. Third, it writes the intervention metadata to a JSON waypoint file, `waypoints/intervention_metadata.json`, which later steps of the protocol workflow draw on. Fourth, it confirms that everything is ready for protocol development to begin.